Subagents, the specialized agents that Claude Code can run in parallel on large jobs, fit a big refactor when you hand over the whole job at once. Describe the complete change in a single request instead of going file by file, so that Claude can parallelize it. A prompt like this one covers the entire refactor:

```
update every API call in src/ to use the new client
```